**`organizationAnnouncement` in Claude Desktop**

`organizationAnnouncement` is a managed configuration key of type `object` that holds an organization announcement. Claude Desktop added it in v5.1231.0 (2026-11-10). In JSON for local-file or bootstrap configuration, it appears as `appearance.announcement`:

```json
{
  "appearance": {
    "announcement": {
      "title": "<string>",
      "body": "<string>",
      "placement": "<inline|modal>",
      "id": "<string>"
    }
  }
}
```

Update every device before putting the key in a device profile. Older versions on Linux refuse a profile containing any key they do not know, and older versions on Windows refuse a profile made up only of such keys. When that happens, the settings made in Setup stop applying as well.